`web_fetch` has a cost attached on self-hosted Claude Managed Agents: each fetch adds a model request. The bill for that request comes from your inference provider, which is also the party that runs the fetch. The tool lets agents read web pages, and it is off by default on a self-hosted server until web tools are turned on.